The `endpoint_url` of an `anthropic_telemetry_destination` (Anthropic Terraform provider) is tied to the destination's request headers. Changing the URL's scheme, host or port requires either changing `headers_wo_version` in the same apply or replacing the resource:

```
terraform apply -replace
```

If neither is done, the API removes all headers from the destination and `header_names` reads back empty. The provider does not send the headers again until `headers_wo_version` changes.